Once a history rewrite in a Claude API harness is confirmed as a threat to preserved thinking (the rule that a replayed `thinking` block must match the conversation before it), four questions need written answers. Where in the code does it happen? Which class of traffic does it affect? Was it intended, like a compaction the product relies on, or accidental, like an unneeded timestamp? And what caused it, in the API's wording? That last answer is the `pattern`.